Two lessons came out of Dmitri's session with Claude Code on a game studio's tools repository. One is a code style pattern that every teammate follows. The other is a quirk of his own laptop's setup, which would only clutter his colleagues' notes.

The `/revise-claude-md` command, from the claude-md-management plugin in Anthropic's claude-plugins-official repository, handles this split. While updating a project's memory files with session learnings, it tells Claude to decide where each addition belongs, and it defines two destinations:

- `CLAUDE.md` is team-shared and checked into git.
- `.claude.local.md` is personal and local only, and it is gitignored, meaning git does not track it.

By those definitions, the style pattern suits `CLAUDE.md`, where Dmitri's teammates receive it through git. The laptop quirk suits `.claude.local.md`, which stays out of the shared repository.